Browsing his login service's admin page, Henrik finds a long list of apps that nobody on his team added. The service sits in front of his company's product-search tools.

Those tools run on an OAuth-protected MCP server, and the likely cause is Dynamic Client Registration (DCR). If an authorization server supports DCR with an open `registration_endpoint`, anyone can register a client.

What Henrik does depends on his MCP clients. If they don't depend on DCR, for example because they identify themselves with a pre-registered ID or a client metadata document, he should disable it. If some clients do depend on it, he leaves it on and restricts registration with controls such as trusted hosts and rate limits.